A construction firm's prompt checker looks up project codes in an aging database that occasionally hangs. The developer needs to tell site managers what Claude will do on those occasions: wait, refuse or carry on.

The checker is the firm's AI security server under Inference hooks, the Claude Enterprise feature that collects an allow or deny verdict before inference. Waiting is bounded by the verdict timeout, which the organization configures and which is 5 seconds by default. When no verdict arrives in that time, the organization's failure handling setting decides the outcome. The same setting applies if the server is unreachable or returns an error.

The setting offers two choices: block the request, or allow it to proceed without inspection. Blocking stops site managers whenever the database hangs past the timeout, while allowing keeps them working with those requests unchecked.